# Telling Claude API spans from Anthropic SDK spans

To work out who emitted an OpenTelemetry span for Claude traffic, look at its service and scope. If the span reports your application's service name, the Anthropic SDK may have created it, and its instrumentation scope confirms this: SDK scopes read `com.anthropic.sdk.<language>` or `com.anthropic.sdk.cli`, followed by `.<platform>` for a cloud platform's client, along with the version of the package. A span created by the Claude API instead reports the scope `com.anthropic.claude-platform`, and its `service.name` is `claude-platform`.